Claude Code, the Anthropic coding product that takes on bug fixes, tests and multi-day migrations, is available for three operating systems. Anthropic's product page names them as macOS, Linux and Windows. The user sets Claude Code's permissions and can steer and review its work from the desktop, terminal, IDE, Slack or the web.